**Q: In my Windows Zoom app I want the "Ask AI Companion" button to follow the user's permission. How does the Meeting SDK tell me they've gained or lost it, or that asking for it didn't work?**

Two callbacks on `IMeetingAICompanionQueryHelperEvent` in the Zoom Meeting SDK for Windows cover this for AI Query. `onSendQueryPrivilegeChanged(bool canSendQuery)` fires when the privilege to send queries changes: true means the user can now send questions, and false means the user lost that ability. `onFailedToRequestSendQuery(bool bTimeout)` fires when getting the send-query privilege failed.

```cpp
void onSendQueryPrivilegeChanged(bool canSendQuery) override {
    if (canSendQuery) {
        // Can now send questions
    } else {
        // Lost ability to send questions
    }
}

void onFailedToRequestSendQuery(bool bTimeout) override {
    // Failed to get send query privilege
}
```